The Claude Console gives customers of Claude Platform on AWS visibility into quotas along with usage analytics, which is one gain over Amazon Bedrock. Support comes directly from Anthropic. Access to new models and features is typically same-day with the Claude API, though this is subject to the platform's feature limitations, while Bedrock follows the Amazon Bedrock release schedule.